After a Friday release, the sole maintainer of a podcast transcript Q&A app notices one number change in the logs: `usage.cache_read_input_tokens`, the usage field that shows cache reads, is now zero on follow-up questions. The release touched a dozen files, and the number points to none of them.

On the Claude API, that drop to zero is the only signal of a prompt cache miss when cache diagnostics is not in use. It shows that the cache was not read, but it gives no indication of what changed in the request.

Cache diagnostics supplies the missing explanation. The maintainer adds a `diagnostics` object to every request, with `previous_message_id` set to `null` on the first turn and to the previous response's `id` afterwards. The API compares the two requests and reports whether they diverged in the model, the system prompt, the tools, or the message history.